The Download Plugin Version Archive endpoint of Anthropic's Plugins API, available to Claude Enterprise organizations, is rate limited to 300 requests per minute. The limit is counted for the organization the key was created in, or for the parent organization if the key has no organization of its own. It is not reserved for archive downloads: all Plugins API `GET` requests and validation requests share it.